**`model` and `effort` inputs of the `Agent` tool (Claude Code)**

`model` and `effort` are two nullable inputs of Claude Code's built-in `Agent` tool, the tool that launches a new agent. `model` overrides the model for that agent and accepts `"sonnet"`, `"opus"`, `"haiku"` or `"fable"`. `effort` sets the agent's reasoning effort and accepts five levels. In Python Agent SDK messages, the fields look like this:

```python
{
    "model": "sonnet" | "opus" | "haiku" | "fable" | None,
    "effort": "low" | "medium" | "high" | "xhigh" | "max" | None,
}
```